**Putting a dollar figure on experiments that haven't started**

A team about to compare many latency changes on a Claude API workload needs a price before spending anything. With no measurements yet, the available inputs are token counts from its logs or code and freshly fetched model pricing, so the range they yield is stated as an estimate. Once the current setup, called the baseline, has been run on the eval, its measured cost per request replaces the estimate for that setup. This is how pricing begins in a measured latency search.